The `patches/` folder inside a Claude Security plugin report directory is where the plugin writes its fixes. Each patched finding gets one `F<n>.patch` file, with a note named `F<n>.md` beside it that explains the change. The plugin never applies these patches automatically. To use one, ask Claude in Claude Code to apply it and open a pull request, or apply it yourself from your shell at the root of the repository.